**The three parts of a customer-held storage setup in Enterprise Frontier Safeguards**

On Claude Platform, Enterprise Frontier Safeguards (EFS) can use a bucket and key that a platform's customer holds. Setting this up covers three things: the bucket, the key, and the linked workspace. A linked workspace is one that is tied to a single customer's user profile.

*The bucket.* In the Admin API, registered buckets go by the name External Storage, and `GET /v1/organizations/external_storage` lists them. The `user_profile_ids[]` filter accepts up to 10 user profile IDs, and an empty entry in it matches storage that you hold yourself. The Python SDK exposes the call under `client.beta` and names the parameter `user_profile_ids`:

```python
import anthropic

client = anthropic.Anthropic()

storages = client.beta.organization.external_storage.list(
    user_profile_ids=["uprof_011CZkZCu8hGbp5mYRQgUmz9"],
)

for storage in storages:
    print(storage.id)
```

For Amazon S3, Anthropic publishes copies of a seven-role CloudFormation template and a Terraform file that show each role's full policy. Those copies exist for review only. The customer runs only the file that comes from the **Connect storage** dialog box.

*The linked workspace.* When a workspace is already linked to the customer, you turn on EFS through the Admin API with a credential that can attach storage. A single request attaches the bucket and turns off Anthropic Human Review. A workspace on Legacy zero data retention (Legacy ZDR) is the exception, because EFS can't be turned on for it.

*The key.* If the customer uses a key, you attach it in the same request as the bucket or in a later one. Until that key is attached, send nothing through the workspace, not even a test request.